A meal-planning service runs its agent on Amazon Bedrock and executes its own recipe-lookup function whenever the agent requests it. The handler looks for the permission outcome on each request event, but the field isn't there.

A function that your application runs itself is a custom tool in Claude Managed Agents (beta on Amazon Bedrock), and calls to it appear as `agent.custom_tool_use` events. The outcome field is `evaluated_permission` (`evaluatedPermission` in Java and PHP, `EvaluatedPermission` in C# and Go), with the values `"allow"`, `"ask"` or `"deny"`.

On Amazon Bedrock, that event includes the field only if one of the agent's custom tools sets a `permission_policy`. The condition concerns the agent's custom tools as a group: one of them must set a policy. If none does, the handler has to cope with the field's absence. A custom tool takes its policy in its own definition.